# Deciding which conditional headers a Claude API request needs

Over raw HTTP, the Claude API has two headers whose presence depends on the request: `anthropic-beta` and `anthropic-workspace-id`. Both are additions to the base set of a basic request, which is `Content-Type: application/json`, `x-api-key` holding the API key, and `anthropic-version: 2026-10-21`. Three questions settle whether to add them.

**Does the request use a beta feature?** If it does, `anthropic-beta` is required, and its value is the feature's beta ID. Refusal fallbacks on `claude-fable-5-2` are one case. The `fallbacks` parameter lets the API re-run a declined request on a fallback model inside the same call, and it travels with `anthropic-beta: server-side-fallback-2026-07-01`.

**Is the API key scoped to the whole organization?** A key of that scope makes `anthropic-workspace-id` mandatory. The value is a workspace ID, which has the form `wrkspc_...`.

**Is the request going to the Admin API?** In that case leave `anthropic-workspace-id` out, whatever the previous answer was. Admin API requests refuse the header, and an organization-wide key does not change that.

The workspace rule in table form:

| Key scope | Request | `anthropic-workspace-id` |
| --- | --- | --- |
| Whole organization | Messages request | Required |
| Whole organization | Admin API request | Refused, so omit it |

The beta question is separate from the other two. A Messages request that uses refusal fallbacks and authenticates with an organization-scoped key sends five headers: the three base headers, `anthropic-beta` with the fallback ID, and `anthropic-workspace-id` with the `wrkspc_...` value.